**We linked this AWS account to our organization months ago. Surely the admin can skip linking during the Bedrock ZDR setup?**

An existing link doesn't excuse the step. After the Anthropic Verification Portal opens for zero data retention (ZDR) on Amazon Bedrock, the admin has 10 minutes to do three things:

1. Sign in to the chosen organization, even when the browser is already signed in.
2. Link the AWS account, even when it is already linked to this organization. Should the portal ask what the account is used for, the answer is **Customer use**.
3. Accept the **Platform Zero Data Retention terms**.

Only the third item is ever skippable. If your company has already accepted those terms, linking the account is enough.